Priya is a contractor who has just inherited a Windows desktop app that embeds live video sessions. The project refuses to compile, and she wants one place that matches each compiler message to a fix.

The Zoom plugin in Anthropic's knowledge-work-plugins GitHub repository has one. The plugin lives under `partner-built/zoom-plugin` and is a Claude plugin for planning, building and debugging Zoom integrations. Its video-sdk skill contains a Build Errors Guide at `skills/video-sdk/windows/troubleshooting/build-errors.md`, which lists common build errors with the Zoom Video SDK for Windows and how to fix them.

Each error entry gives a symptom, a cause and a fix. The entries cover problems such as a missing `uint32_t`, an unlinked `sdk.lib`, a missing `sdk.dll` and an abstract delegate class. The guide also gives the required include order, Visual Studio project settings and a pattern for running MSBuild from Git Bash.